The BioRender connector for Claude, which searches BioRender's library and generates scientific figures, lists six tools in the Claude marketplace. They are `search-biorender`, `render-figure`, `custom-figure-get-preview-job`, `custom-figure-create-session`, `custom-figure-get-session` and `custom-figure-confirm-preview`. Four of the six names begin with the prefix `custom-figure-`, and the remaining two, `search-biorender` and `render-figure`, do not.